From 40 hours to 1 hour is the change that one customer saw in the time needed for sophisticated data transformations, a 40x speedup in creating data pipelines. Anthropic reports the number in its case study of Matillion, a data integration platform. The customer reached the shorter time by using Maia, the AI assistant that Matillion built on Claude.